Bash is turned off for the research analyst in the Chat SDK × Claude Managed Agents quickstart. The stated reason is that the agent reads untrusted web pages. The project's `CLAUDE.md` lists re-enabling bash among the possible extensions but permits it only with an approval surface, and points to the "Why bash is off" discussion in `skill.md`.